**Q: I trim long chats by dropping the oldest message before each Claude API call. Every other request now comes back 400. Coincidence?**

Probably not. The first entry in the `messages` array of a Claude API request must have the role `user`. When your trimming removes the opening user message, an `assistant` message moves to the front, and the API rejects the request with a 400 `invalid_request_error`. This array fails:

```json
"messages": [
  {"role": "assistant", "content": "The file has 40 rows."},
  {"role": "user", "content": "Sort them by date."}
]
```

Make sure the array always begins on a `user` message. Trimming has another risk on models such as Claude Opus 5.6 and Claude Sonnet 5.6: replaying edited history that contains thinking blocks returns a separate 400, `Invalid signature in thinking block`.